An agent that adjusts its plan to each tool result relies on Claude thinking between tool calls. Through the Messages API on the Google-managed version of Claude on Google Cloud, four groups of models offer this outside beta. The Fable and Mythos group is Claude Fable 5.2, 5.1 and 5 plus Claude Mythos 5.2, 5.1 and 5. The Opus group is Claude Opus 5.6, 5.5, 5, 4.8, 4.7 and 4.6. Sonnet covers Claude Sonnet 5.6, 5.5, 5 and 4.6, and Haiku covers Claude Haiku 5.5. The platform's name is Claude Models on Google Cloud (Google managed), and the feature is called interleaved thinking.